A father juggling school pickups has been setting alarms on his iPhone by chatting with Claude. One evening he asks it to look through his calendar and his text messages and set alarms for whatever appointments turn up. He would rather hear a clear no than find out the next morning that nothing happened.

The Superclock plugin from the Claude marketplace includes a skill for this case, `superclock-cannot-do`. It lists what Superclock cannot do, "so an assistant says so instead of pretending." The skill is used when a person asks Superclock for things such as picking the apps a limit counts, or reading their texts, calendar, Health or contacts. His request to read his calendar and texts falls on that list.